**Reference briefing: the five tools of Verisk Underwriting Intelligence**

The Claude marketplace listing for the Verisk Underwriting Intelligence plugin names five tools. All five names begin with `iso_`, and they fall into patterns that make them easier to remember.

| Tool name | Starts with | Ends with |
|---|---|---|
| `iso_losscost_activity_get` | `iso_losscost_` | `_get` |
| `iso_losscost_experienceindex_get` | `iso_losscost_` | `_get` |
| `iso_losscost_indications_get` | `iso_losscost_` | `_get` |
| `iso_visualizer_skill_include` | `iso_visualizer_` | `_include` |
| `iso_premium_audit_advisory_get` | `iso_premium_` | `_get` |

Three of the tools share the `iso_losscost_` prefix and differ only in their middle word, which is `activity`, `experienceindex` or `indications`. Four of the five end in `_get`. The exception is `iso_visualizer_skill_include`.

These tools belong to a plugin whose stated purpose is to make select Verisk underwriting content, insights, workflows and functionality available within Claude through a conversational experience. That availability comes with a condition: the plugin is for authorized customers.

Although the tool names are technical identifiers, the listing describes the user's side in terms of plain language. It says that natural-language interactions let users explore information, analyze risk and support underwriting decisions. The same idea appears in the plugin's tagline, "Ask questions. Get underwriting insights from Verisk."